**Deck problems rated "should fix"**

A chart with no source listed is one of four presentation problems that Anthropic's Pitch Agent plugin says should be fixed. The other three concern wording: language that is casual or informal, claims that are vague and lack specificity, and terminology used inconsistently. In the anthropics/financial-services repository, the severity classification of the ib-check-deck skill gathers all four under the level named Important.